Requester Pays is one of five settings that must remain off on a Google Cloud bucket built by the Terraform file for Enterprise Frontier Safeguards (beta) customer-owned storage. The other four are soft delete, a retention policy, object retention and a default hold. Versioning goes the opposite way and has to remain on, and you must not add a lifecycle rule that deletes objects. Altering what the file created can cause data loss or end Anthropic's access to the bucket.